# Design note: where permission checks belong in a Claude Agent SDK app

An app on the Claude Agent SDK has two places to inspect tool calls: the `canUseTool` callback, which handles calls that still need approval, and a `PreToolUse` hook. They see different traffic.

## Checks on pre-approved calls go in the hook

A call approved by an allow rule (`allowedTools` in TypeScript, `allowed_tools` in Python), by `acceptEdits` mode or by `bypassPermissions` mode silently skips the callback's checks. A `PreToolUse` hook runs for those calls too, so logic that must cover them belongs there.

## The callback must handle calls that allow rules can't approve

These duties apply outside `dontAsk` mode, where Claude Code denies most such calls without invoking the callback.

- **Answering prompts.** `AskUserQuestion`, MCP tools carrying `_meta["anthropic/requiresUserInteraction"]` (Claude Code v2.1.199 or later) and connector tools the organization set to `ask` are answered in the callback. Connector calls come with the reason `Your organization requires approval for this tool`.
- **Ruling on `always_ask` tools.** When a TypeScript app sets a custom tool's `permission_policy` to `always_ask`, the callback decides its calls. Changing the policy mid-session stops them from arriving.
- **Ruling on scheduled tasks.** Each `RemoteTrigger` call that creates, changes or runs a cloud scheduled task and reaches the callback needs an allow or a deny.

## Modes that can act first

The callback isn't guaranteed to see the last two kinds. An `always_ask` call can in some cases be approved earlier in `auto`, `plan` or `bypassPermissions` mode. Those `RemoteTrigger` calls are approved beforehand by `bypassPermissions`, and auto mode's classifier can approve them as well.